**"All spots same type" in spatial deconvolution**

"All spots same type" names a failure described in the spatial deconvolution reference of the scvi-tools skill in Anthropic's bio-research plugin. Spatial deconvolution estimates cell type proportions at each spot of a spatial transcriptomics sample from a single-cell reference, and in this failure every spot comes out as the same cell type. The document gives over-smoothing as the cause. Its remedy has two parts: adjust the model parameters, and check the diversity of the single-cell reference.